**Q: I resumed a Claude Code session and got `No such tool available` for an MCP tool that worked earlier in the same conversation. What happened?**

One cause is that the server didn't connect in time. After a resume, Claude can call a tool it sees in the saved conversation while that tool's Model Context Protocol (MCP) server is still connecting.

During the server's first connection attempt, Claude Code holds such a call for up to 10 seconds and runs it once the tool becomes available. When the server doesn't connect within that window, the call fails with the `No such tool available` tool error. The `/mcp` panel shows the server's status and, once it is connected, its tool count.